**Can a Claude Managed Agents agent log in to an OAuth-protected MCP server as itself? I'd rather not hand it my own token.**

It can, through workload authorization grants (WAG), a beta feature on the Claude API that your organization gets by request. WAG belongs to agent identity in Claude Managed Agents. With it, the agent reaches an OAuth-protected MCP server under its own identity, so the calls aren't made as you.

You also have no secret to look after: WAG leaves you no token to create, store, or rotate. The feature is based on the Workload Authorization Grant draft specification, published as `draft-carleton-workload-authz-grant` at https://datatracker.ietf.org/doc/draft-carleton-workload-authz-grant/. The MCP server has to support WAG, so check its documentation first.